**I assume the cites and quotes in a brief from the claude-for-legal case-brief skill have already been checked. Can I rely on them in a memo?**

Not until you check them yourself. The default template of the law-student plugin's case-brief skill ends with a citation check stating that the case cite, quoted language and any supporting authority were generated by an AI model and have not been verified. It warns that "AI-generated citations are sometimes fabricated or misquoted." Before relying on them in a brief, memo, outline entry or exam answer, it says to look them up on Westlaw, CourtListener or your school's research tool.